Console agent builder is the visual tool, found at platform.claude.com/workspaces/default/agents/create/, for creating, testing and iterating on agents in Claude Managed Agents. It is part of the Claude Console and is in beta on every model. A developer adjusts the agent's configuration interactively, with no code written yet, and later runs the finished agent from code with the API. Managed Agents itself is in beta on the Claude API and on Claude Platform on AWS.